A team building a live-captioning summary tool for conferences copies its Claude API limits into a sales contract draft, promising customers exactly that much throughput. An engineer asks whether those numbers are capacity that Anthropic has reserved for them.

They are not. The limits on the Claude API describe the maximum usage an organization is allowed, and they are not guaranteed minimums. A published figure is a ceiling that the organization may not exceed, so the team should not present it as promised throughput.

The purpose of the limits explains why. Anthropic puts them in place to mitigate misuse, to manage capacity on the API, to reduce unintentional overspend, and to distribute resources fairly among users. They are also designed to have as little impact as possible on common customer usage patterns.